While debugging his lab-notes app, Jonas spots an empty text segment in the middle of an otherwise smooth answer. He configured `fallbacks: [.opus4_8]` for `.opus5_5` earlier and wants to log whether two models wrote that reply.

This is expected in `ClaudeForFoundationModels`, the beta Swift package for Apple's Foundation Models framework (OS 27 betas). A model can decline after it has started to answer. The fallback, a model on which the API retries a declined request, then continues from the declining model's text, so the response reads as one answer. The empty text segment marks the handover, and the response entry in the `LanguageModelSession` transcript reports it:

```swift
for case .response(let entry) in session.transcript {
  if let handover = entry.claudeHandovers.last {
    print("\(handover.fromModelID) declined, and \(handover.toModelID) finished the answer")
  }
}
```

`fromModelID` names the model that declined, and `toModelID` names the one that finished.